**gmail-fetch.md in the contract-review skill**

`gmail-fetch.md` is a reference file belonging to the contract-review skill of Anthropic's Small Business plugin. It lives in the GitHub repository anthropics/knowledge-work-plugins, at `small-business/skills/contract-review/reference/gmail-fetch.md`. Its job is to tell Claude how to locate a contract that arrived by email: Claude is to use the Gmail MCP connector to find contract attachments in recent messages. The file covers the search, the handling of results, a fallback message and a short list of prohibited actions.